**I've done mapping jobs like this before, and drawings never match the asset register perfectly. Does the Claude for Manufacturing floor view just discard the leftovers?**

It discards neither kind. In the floor view of the daily-production-report skill, the schematic that shows machine figures on the plant's floor plan, mismatches in both directions are listed under the schematic. A machine that appears on the drawing but matches no asset goes under *On the plan, not in the data*. An asset present in the data with no machine on the drawing goes under *Not on the floor plan*. The lists printed under the schematic each come with a count, so a reader can see how much did not match.